An operator who wants a proposed price change or restock to go live has to approve it somewhere other than the chat, because words typed into the conversation carry no approval. The mechanism depends on the runtime: Claude Managed Agents uses an always-ask permission policy set on the apply tool, the Claude Agent SDK console shows a confirmation prompt, and the Messages API path puts a button in the merchant portal. This rule governs every staged change from the Claude for commerce merchant agent.